Scheduling software for veterinary clinics keeps every clinic's chats in one shared table. Each clinic has its own account for calling Claude Haiku 5.5, and the accounts are not linked. To spread the load, a background worker resumes a stored chat with whichever clinic's credentials happen to be free.

That shortcut silently discards reasoning. A Claude Haiku 5.5 thinking block, the part of a response that holds the model's reasoning, is usable only by the account that produced it or by a linked account. When the worker replays a chat through a different account, the API removes those blocks before the model receives them and returns a successful response, with no error.

The fix belongs in the worker. It records which account produced each conversation and sends every later Messages API request for that conversation through the same account.